**First time using Workload Identity Federation (WIF) on Kubernetes. What do I pass to the Anthropic Python client so it logs in?**

Pass nothing. With WIF, the pod's projected service account token is exchanged for an Anthropic access token, and the Python SDK takes its settings from the pod's environment: `ANTHROPIC_IDENTITY_TOKEN_FILE`, `ANTHROPIC_FEDERATION_RULE_ID`, `ANTHROPIC_ORGANIZATION_ID`, `ANTHROPIC_SERVICE_ACCOUNT_ID` and `ANTHROPIC_WORKSPACE_ID`. Once the pod spec sets those, this code calls the Claude API:

```python
import anthropic

client = anthropic.Anthropic()

message = client.messages.create(
    model="claude-opus-5-6",
    max_tokens=1024,
    messages=[{"role": "user", "content": "Hello, Claude"}],
)
print(next(block.text for block in message.content if block.type == "text"))
```

The final line prints the text of the first content block whose type is `text`.